Skills in Claude apps need no manual selection. Each skill is a folder of instructions, scripts, and resources, and Claude automatically invokes the relevant ones based on the task the user gives it. The skills in use are visible as well, because they appear in Claude's chain of thought as it works. Anthropic's full name for the feature is Agent Skills.